**Why an upstream can reject requests for a gateway alias**

Amazon Bedrock or Google Cloud's Agent Platform, sitting behind a gateway, can refuse a Claude Code request that includes adaptive reasoning, effort, or context management fields. One way those fields arrive is through a gateway alias or another model ID unknown to Claude Code, for which the client includes all that current Claude models accept on the Claude API. This behavior is specific to connections in the Anthropic Messages format.